A structural biologist sees real antibodies scoring near zero in a computational screen and wants to know what failed: did the software get their shape wrong, or put them in the wrong place? Binder Gauntlet's back-tests page, in Anthropic's life-sciences repository, says its PD-L1 misses look like docking misses, not folding misses. The missed single-chain Fvs (antibody variable regions) of atezolizumab and durvalumab had about the chain confidence of the recognised ones: binder pLDDT was 0.86–0.89 against 0.89–0.91 in the fast ESMFold2 configuration. That figure is a chain average dominated by framework β-sheet and silent about the loops. The single-domain antibody KN035 was lower, at 0.77–0.79, and 0.50–0.64 on Protenix. The missed binders were simply not placed on PD-L1: best-seed ipTM was 0.19–0.69 across programs, and the screen's interface confidence, ipSAE, never exceeded 0.28.